Files API uploads can be processed by the Python environment of the Claude API's code execution tool in a range of formats. For data, the list includes CSV, JSON, XML and Excel in both .xlsx and .xls form. For images, it includes JPEG, PNG, GIF and WebP. Text files are handled too, among them .txt, .md and .py. The uploaded file is referenced in the user message with a `container_upload` content block, in a request that includes the tool.